# Troubleshooting: an MCP task waiting in `input_required` (SEP-2322 design)

These entries cover the persistent, Task-based workflow in Model Context Protocol proposal SEP-2322, Multi Round-Trip Requests (created 2026-02-03). That proposal records the design as accepted. For later changes, the current MCP specification is the authority.

**The `tasks/get` result shows `input_required`, but there is no question in it.**
That matches the proposal's example. A periodic check with `{"method": "tasks/get", "params": {"taskId": "..."}}` returns `status` (for example `input_required` or `completed`), `taskId`, `statusMessage`, the `createdAt` and `lastUpdatedAt` timestamps, `ttl` and `pollInterval`. The input requests come from a different call: send `tasks/result` with the `taskId`.

**It is unclear how the answer refers to the question and the task.**
Compare the params of `tasks/input_response` with this shape:

```json
{
  "inputResponses": {
    "echo_input": {
      "action": "accept",
      "content": { "input": "Hello World!" }
    }
  },
  "_meta": {
    "io.modelcontextprotocol/related-task": {
      "taskId": "echo_dc792e24-01b5-4c0a-abcb-0559848ca3c5"
    }
  }
}
```

Each entry in `inputResponses` sits under the key that the server used for the input request, here `echo_input`. The task ID goes in `_meta` under `io.modelcontextprotocol/related-task`, inside the params.

**The reply to `tasks/input_response` has no tool output.**
This reply is an acknowledgement. A server that successfully received the message should send a `JSONRPCResultResponse` that includes the `taskId`, carried in `_meta` under `io.modelcontextprotocol/related-task`. The server can then complete the task using the input, and the status changes to working.

**The reply is a `JSONRPCErrorResponse`.**
The server sends this form of response to `tasks/input_response` when an error occurs.